The infrastructure lead at a freight-tracking company is writing a deployment check that prints the organization's Claude throughput ceilings. She has a Console Admin API key and wonders what to call the environment variable, guessing that administrative keys need a special name.

For the Rate Limits API, part of the Claude Admin API, the variable is `ANTHROPIC_API_KEY`. The Anthropic SDK's default client reads the Admin API key from it, and so does the CLI. She puts the Admin API key in that variable for the deployment check's process, and the Python client needs no key argument:

```python
client = anthropic.Anthropic()

rate_limits = client.organization.rate_limits.list()
```

If the variable instead held a key scoped to a single workspace, such as a workspace key, the call would not work.